Kepler, the startup that uses Claude as the reasoning and interpretation layer of Kepler Finance, benchmarks a new model version within hours of Anthropic shipping it. The results are read per stage of Kepler's multi-stage pipeline. According to Anthropic's April 30, 2026 article, the team then knows exactly which stages improve, which regress and which need prompt adjustments.